Switching a hand-written Claude API request from a Developer API key to an access token can mean changing headers too. A request that carried the key in the legacy fallback header, `x-api-key`, can't simply have the token dropped into the same place, because access tokens aren't sent there. The token goes here:

```http
Authorization: Bearer <token>
```

A request that already sent its Developer API key as the bearer value keeps the same header. Unless `x-api-key` is set, every direct HTTP request that calls Claude needs `Authorization`.